A null key in the `web_fetch` URL source settings of the Claude Managed Agents beta API signals that nobody set that key. The effect is permissive: all URLs coming from that source are allowed. This rule is part of the object recording which sources supply URLs that the `web_fetch` tool may fetch, and the object's name is `BetaManagedAgentsWebFetchURLSources`.